**`image.tag`, `image.reference` and `image.references` need repointing**

`image.tag`, `image.reference` and `image.references` are values that a server or sandbox values file may set in a Kubernetes deployment of self-hosted Claude Managed Agents. When such a file is copied for an upgrade, these values still name the previous images. Left that way, the previous images continue to run, and Helm may nonetheless report success. Change any of the three that a copy sets so that it names the images built and pushed from the new archive, which are tagged with that archive's release number.